A county social services planner sees many residents who need both medical care and public assistance but fall through the gaps, and she asks whether any company is using AI to reach such people at scale. Pair Team says it is. Its CEO, Neil Batlivala, describes the company on Anthropic's healthcare solutions page as "building the safety net of the future." He says Claude "is accelerating how we design and ship software across healthcare and public assistance and shaping our architecture toward fully autonomous agents." According to Batlivala, that is what allows Pair Team "to scale high-quality care management to millions who've historically been left out." The planner should note his tense: the architecture is being shaped toward fully autonomous agents, a direction he describes as under way.